`expansion-kickoff` is a skill in the Employment Legal plugin for Claude that starts international expansion planning for a new country. The plugin's marketplace listing says it gathers intake and runs EOR vs. entity framing, where EOR stands for employer of record. It also drafts cross-functional questions and surfaces country-specific flags for the country being considered.